**Output shape and lower effort as alternatives to fast mode**

An output shape (a specified form for the answer) and a lower effort level (effort sets how many tokens the model spends) both reduce the number of output tokens Claude writes. They move the same latency term as fast mode, the paid Claude API option set with the `speed` field, and they add no cost. They aren't exempt from testing: a shape can cut content the task needs, and lower effort trades some capability. Each needs the eval as much as fast mode does.